**Q: For an auto-enabled Claude skill that came from a share, can I see who shared it, when, and whether it went to a person or a group?**

All three details have their own optional fields on the `claude_skill_auto_enabled` activity in the Claude Compliance API feed (GET `/v1/compliance/activities`). They apply to skills turned on because of a share:

- `shared_by_user_id`: the member who did the sharing
- `shared_at`: a date-time for when the skill was shared with the member or with their group
- `shared_via`: "direct" when it was shared with the member personally, "group" when it was shared with a group the member belongs to, or "unspecified"

The skill itself is described by `skill_id`, `skill_name` and `skill_version`, which are also optional.